**Diagnosing a Claude Code installation without opening a session**

Install health, settings-file validation errors and Remote Control eligibility can all be checked from the shell, with no Claude Code session started. The command that prints these diagnostics only reads and reports:

```bash
claude doctor
```

If you want a checkup that is able to apply fixes as well, start a Claude Code session and run the in-session `/doctor` command there instead.